**Q: What does a typical deep-mode win look like in the math-olympiad skill? I'm picturing hours of number crunching.**

The archetype the skill describes is much smaller than that. In Anthropic's math-olympiad plugin, deep mode is the single agent that takes over when the time-limited standard workflow abstains. In the typical success, that agent receives the proven-so-far state plus a note like "one case of Lemma 5 is open", and it finds a 3-line argument that the case split had been obscuring. According to the skill, this often takes under 10 minutes with almost no computation. The skill puts it this way: "Deep mode is about giving the problem sustained attention, not throwing compute at it."